**One of my Claude Managed Agents runs needs a different system prompt than usual. I figured the agent's settings were fixed for all sessions, so do I need a second agent? (Ruby SDK)**

A second agent isn't necessary. `model`, `system_` and `tools` are set on the agent object, which is why they are arguments to `client.beta.agents.create`. A session can still override them, for that session only, by using the `agent_with_overrides` form of the `agent` parameter in `client.beta.sessions.create`.

That fits your one-off run. A lasting change is a different operation: `client.beta.agents.update` creates a new version when the update changes the agent. In Ruby the prompt field is spelled `system_`, with a trailing underscore, to avoid shadowing `Kernel#system`.